**We won't get read access to live data for a while. I assume we can begin our agent evals on historical cases and pay for it later. Correct?**

Yes, that matches the playbook from Anthropic's forward deployed engineering (FDE) team. When read access to live data is not available early, a team can start from historical cases, with subject matter experts annotating the reasoning behind each outcome. The build gets moving that way.

The cost usually appears in production shadow mode, the stage where the agent runs on live cases beside the current process and its outputs are not acted on. The playbook expects more work there because historical records lean toward the common paths and rarely include the reasoning behind a decision.